No single cache-read price holds across all Claude models, because Anthropic's rate for reading cached input tokens differs from one model to another. The figure of $0.20 per million tokens, which is 60% lower than the Claude Opus 5 rate, applies to Claude Opus 5.5. That reduction is steeper than the 20% cut that Opus 5.5 received on its regular input and output prices of $4 and $20 per million tokens.